An operations manager, Femi, has just changed which model Claude uses in his finance team's Slack channel. A long budgeting thread has been running since morning, and he wonders whether to tell everyone to start over in a fresh thread.

Usually there is no need. When the Claude Tag **Model** setting changes for a scope (a channel, a workspace, or the organization), new sessions start on the new model. A thread already underway switches at the next message anyone posts there. One exception applies: if someone in that thread has already had Claude switch models, the thread doesn't follow the changed setting.

To confirm the result, Femi reads the footer of Claude's next reply. Each Claude reply in Slack names the model that handled it in the footer, which shows what the scope is running.